Secret names in a Claude Code GitHub Actions workflow tell each step which repository secret to read. When a run on Amazon Bedrock, Google Cloud's Agent Platform, or Microsoft Foundry hits an authentication error, check that those names match the secrets you added to the repository. This Amazon Bedrock step, for instance, needs a repository secret called `AWS_ROLE_TO_ASSUME`, which holds the ARN of the IAM role:

```yaml
- name: Configure AWS Credentials (OIDC)
  uses: aws-actions/configure-aws-credentials@v4
  with:
    role-to-assume: ${{ secrets.AWS_ROLE_TO_ASSUME }}
    aws-region: us-west-2
```